**Q: How is `claude_apps_tagged_request_count` computed, and why is it null on my 90-day query?**

Your range is too long: the field is null whenever the date range exceeds 31 days. It is also null if tags aren't available to the organization, rows are grouped, the request filters by `rbac_group_id` or `project_id`, or the counts can't be read.

When present in `GET /v1/organizations/analytics/users`, it counts the user's requests to Claude models that ran under a tag, across all products. A request inside a project counts if that project has a tag, while any other request counts if its chat or session has one. A recent day's count can still grow. The endpoint needs a Claude Enterprise plan and an API key with the `read:analytics` scope.